**Back-of-envelope method: from file size to prompt cost on Claude Mythos 5.2**

Suppose you have a product manual of 1,000,000 Unicode characters and want to place it in every prompt to Claude Mythos 5.2, a model open to verified organizations. Three quick conversions give a usable estimate.

**Characters to tokens.** With the current tokenizer, first used by Claude Opus 4.7, 1M tokens corresponds to about 2.5M Unicode characters or 555k words. The manual is therefore near 400k tokens. If your notes say 750k words per 1M tokens, they describe models that came before this tokenizer and will undercount here. The familiar figure of roughly 150k words for 200k tokens reflects that same larger ratio.

**Tokens to dollars.** Multiply 0.4 million tokens by the rate that applies:

- Plain input at $8 per million: $3.20
- Write to the 5m prompt cache at $10 per million: $4.00
- Write to the 1h prompt cache at $16 per million: $6.40
- Read from the cache at $0.20 per million: $0.08

Storing the manual costs more than sending it once, while each cached read costs 2.5% of the plain input price. That percentage holds for Claude Mythos 5.2 and should not be copied to other models without checking their rates.

**Adjust for speed.** These amounts use the standard rates. Claude Mythos 5.2 also has fast mode, which produces output faster in Messages API requests and is billed at premium pricing. If the manual backs an interactive tool that will run in fast mode, redo the estimate with fast mode prices.